Artifacts in Claude Code received a library-versioning improvement in version 2.1.293. According to Anthropic's changelog for that release, Claude pins libraries to exact versions, and the versions it pins are two weeks old or older. The rule therefore has two parts: the version is fixed exactly, and it has a minimum age of two weeks.